Once per Google Cloud project, someone has to enable the Agent Platform API and request access to the Claude models the project will use. Those access requests are made in the Model Garden of Google Cloud's Agent Platform (formerly Vertex AI), found at https://console.cloud.google.com/vertex-ai/model-garden. Claude Code does not perform these steps during sign-in. What it does provide for the remaining work, the configuration of Claude Code itself, is the Agent Platform login wizard.